**I thought connecting an agent to an OAuth-protected MCP server always meant storing a secret for it. Any way around that on the Claude API?**

Workload authorization grants remove that need. They launched in beta on December 8, 2026, for Claude Managed Agents on the Claude API, as part of agent identity. With a grant, an agent can call an OAuth-protected MCP server as itself, and there is no secret for you to store.

Access isn't automatic. To use the grants, request access with the form at https://claude.com/form/workload-authorization-grants. If your agents run on self-hosted Claude Managed Agents, workload authorization grants were added there in beta too, on December 9, 2026.